To apply a team's own rules about which security findings count as false positives, write those rules in a text file and give its path to the review step in the GitHub Actions workflow. With a file saved as `.github/false-positive-filtering.txt`, which is the example name in the documentation, the step looks like this:

```yaml
- uses: anthropics/claude-code-security-review@main
  with:
    false-positive-filtering-instructions: .github/false-positive-filtering.txt
```

The `uses:` line selects the action at the `main` reference, and the input under `with:` names the file. The action configured this way is the Claude Code Security Reviewer.